Hassan uploads plugins for a publishing company's engineering group. He wants his release notes to say whether an upload was checked and whether the check flagged anything.

The Plugin object returned by Create Plugin in the Plugins API (`POST /v1/organizations/plugins`) has a `content_scan` field for this. In the endpoint's example response it is an object with `assessment`, `reason` and `status`:

```json
"content_scan": {
  "assessment": "warn",
  "reason": "credential_exposure",
  "status": "completed"
}
```

This example shows a finished scan with the assessment `warn` and the reason `credential_exposure`. Hassan should read `status` first. It is `processing` while a scan runs, `completed` when it ran to completion, and `errored` when it could not run or while its outcome cannot be read.

Only Claude Enterprise organizations have the Plugins API. Claude Platform (Claude Console) organizations and organizations with HIPAA readiness enabled are excluded.